A cron job at a meme-caption app rewrites the region setting whenever calls start failing, hopping from one location to the next. The app has no preference about where its requests are processed. It only needs them answered as often as possible.

On Claude Models on Google Cloud (Google managed), the recommended global endpoint does this routing itself: requests go to any region with available capacity. It suits workloads that want maximum availability and have flexible data residency. The region value is `"global"` and the host is `aiplatform.googleapis.com`. In the Python SDK:

```python
from anthropic import AnthropicVertex

project_id = "MY_PROJECT_ID"
client = AnthropicVertex(project_id=project_id, region="global")
```

Price points the same way. On Claude 4.5 and later models, multi-region and regional endpoints cost 10 percent more than global, so the app avoids that premium.